**Runbook: First Hour of a Preserved-Thinking Investigation**

Use this when a Claude API integration on a preserved-thinking model such as Claude Mythos 5.1 or Sonnet 5.5 is suspected of altering earlier context. These models check each replayed `thinking` block against the `system` prompt, tools and messages that preceded it.

1. **Locate the tools.** The `/claude-api preserved-thinking-migration` workflow provides `prefix_diff.py` and `drop_block_probe.py` under `shared/preserved-thinking-migration/`, a path relative to the skill's base directory. Both are Python 3 with no dependencies.
2. **Stay in your project directory.** Prefix the skill's base directory to the script path instead of changing into it, so that relative capture paths resolve against your project.
3. **Know when credentials matter.** Only the probe's live modes need them, and neither script prints them.
4. **Confirm the check is on.** Run `drop_block_probe.py` with `--self-test`. It is a three-request proof, and a non-zero exit means that the check is not running.
5. **Search the code.** The `--scan` option of `prefix_diff.py` greps a repository for the usual culprits.
6. **Compare real traffic.** Run `prefix_diff.py` over consecutive request bodies. It diffs the parts that the check compares and names each difference in the API's own vocabulary.
7. **Replay a capture.** `drop_block_probe.py` resends a captured conversation with the controls turned on and records what was dropped and why, by turn and by conversation.
8. **Clear the accidents first.** A system prompt that is re-rendered with a date, a counter or live state is a Tier 1 cause. So is drift from a round trip through an SDK or your own domain model. The product needs neither edit, so delete it.